# Glossary of memory store log lines from `EnvironmentWorker`

In a Claude Managed Agents (beta) self-hosted environment, the SDK's `EnvironmentWorker` (Python, TypeScript, Go) downloads each attached memory store to `/mnt/memory/<store-name>/` and syncs it on an interval. The entries below translate the messages it logs when it cannot set a store up.

**`cannot create the memory store's folder`** appears with `the worker host must make this mount path writable`. The account running the worker lacks permission to make directories under `/mnt/memory`. Grant it:

```bash
mkdir -p /mnt/memory && chown <worker-user> /mnt/memory
```

**`something already exists at the memory store's path`** points to a directory that a killed worker left behind. Deleting the directory named in the message clears the way, at the price of any edits in it that had not synced.

**`the work item carried no sessions token`** (in Go, `ErrSessionMemoryNoToken`) says that the per-session `secret` never arrived, so the work item fails. There are two possible causes:

- The script that spawns the sandbox didn't forward `ANTHROPIC_WORK_SECRET`. Add the variable to the sandbox's environment.
- Memory on self-hosted environments isn't enabled for the organization. If an in-process worker, one that polls and runs in a single process, still logs the line, contact support.

**After the repair.** A session whose work item failed on a mount error stays `idle` with `requires_action` and shows no error event. Once the host is fixed, send `user.interrupt` to that session. This puts the work back in the queue, and the mount is tried again at the next claim. The order matters, since a retry on an unrepaired host meets the same fault.